# How to prepare `claude -p` jobs for Claude Code 2.1.348

Scripts usually run Claude Code through `claude -p`, where nobody is at the terminal to answer questions. Version 2.1.348 (December 15, 2026) changed five things about such runs. Confirm your version with `claude --version`, then work through these steps.

1. **Survive a damaged config file.** Set the environment variable `CLAUDE_CODE_RESTORE_CONFIG_FROM_BACKUP`. The release added it so that `claude -p` restores a damaged `~/.claude.json` from its newest good backup instead of exiting.

2. **Keep stderr in your logs.** The release added a warning there for runs that continue although a managed hook couldn't run, timed out or returned invalid JSON. On Windows, the warning appears only with text output in a terminal.

3. **Decide what happens when the account differs.** After this release, `claude -p` stopped before a chat that belonged to a Claude plan continued on a Console API key. Pass `--fork-session` or `--allow-account-switch` to go on.

4. **Move trusted arguments into the prompt.** Skills and commands can contain `!` shell lines. In `claude -p` and piped runs, the release left such a line for Claude to run whenever it used piped arguments beyond one plain word. If you trust the arguments, pass them in the prompt instead.

5. **Recheck jobs that gave up on `xargs`.** A permission rule can allow a program without allowing it through `xargs`. In that situation, the release had Claude run the program directly instead of giving up, both in `claude -p` and in `dontAsk` mode.